Agent Approval Check, the GitHub Action in anthropics/claude-code-action that gates agent-authored pull requests, counts distinct human approvals from two places. It takes the latest `APPROVED` review per login, and it adds any `/approve <head-sha>` comment whose SHA matches the PR's current head commit. Only users with write access to the repository count, and the action verifies this for each user through the collaborators permission API. Agent logins and excluded-bot logins never count.